**Levels of the Zoom Video SDK for Linux hierarchy**

`IZoomVideoSDK` is Level 1 of the Zoom Video SDK for Linux, the singleton at the top of the object hierarchy mapped by the Zoom plugin's video-sdk skill. Level 2 splits in two: session info, an `IZoomVideoSDKSession` returned by `getSessionInfo`, and the feature helpers. Beneath the session, Level 3 holds the `IZoomVideoSDKUser` objects. Level 4 holds each user's pipes, of type `IZoomVideoSDKRawDataPipe`, which come from `GetVideoPipe` or `GetSharePipe`.